Jamf is a large North American software company that manages and secures Apple devices for more than 70,000 customers worldwide. According to Anthropic's customer Q&A with the company, Jamf rolled out Claude Enterprise across all 16 of its departments. After that rollout, its engineering team found Claude Cowork, Anthropic's product for letting Claude complete tasks autonomously, and started replacing spreadsheets and checklists with guided workflows that can be reused.